Infringement or invalidity contentions call for a claim chart with pin cites, flags on claim construction, coverage of dependent claims and a verification workflow. In Anthropic's claude-for-legal repository, that detailed element-by-element chart comes from `/litigation-legal:claim-chart`. The ip-legal plugin's infringement-triage skill hands off to it, because the triage's own chart is only an initial look that shows which mappings are strongest and which are weakest.